A logic professor lowered two options meant for the final write-up stage, and he asks whether they will matter on a run whose goal was proved and checked midway through.

Those options are REFINE_STEPS (default 2) and MAX_COMMIT (default 9) of `/math-proof:siege`, a skill in the math-proof plugin for Claude Code. After the rounds end, the skill enters a proof tail, the stage in which `proof.md` is written, checked and finalized. There are two versions. REFINE_STEPS and MAX_COMMIT both apply to the FULL proof tail. A run whose final goal was certified during the rounds gets the SHORT tail instead, as in the professor's case. The longer ending, with extra revision passes and a last wave of full proof attempts, is used unless the final goal was both proved and checked twice during the rounds.